# Troubleshooting: an MCP task request returns a JSON-RPC error

This entry applies to clients using the Model Context Protocol (MCP) Tasks Extension as defined by SEP-2663 (Final, created 2026-04-27). That proposal is a historical record, so changes made after finalization appear only in the current specification. A task is the asynchronous handle that a server can return from `tools/call`.

## Symptom: `-32602` when polling

```json
{
  "jsonrpc": "2.0",
  "id": 71,
  "error": {
    "code": -32602,
    "message": "Failed to retrieve task: Task has expired"
  }
}
```

Invalid params (`-32602`) means that the `taskId` is invalid or nonexistent. The SEP's examples use this one code for both the message above and "Failed to retrieve task: Task not found". A not-found message does not prove that the ID was wrong. Servers have no obligation to keep tasks indefinitely, and one that purged an expired task may compliantly say the task cannot be found.

Only `tasks/get` is guaranteed to produce this error, because it is a MUST there. For `tasks/update` and `tasks/cancel` it is a SHOULD.

## Symptom: `-32021`

Missing Required Client Capability means that the client never declared the extension. Servers MUST send it to non-declaring clients that call `tasks/get`, `tasks/update` or `tasks/cancel`, or that ask for task notifications on `subscriptions/listen`. Support is signalled in per-request capabilities, using the label `io.modelcontextprotocol/tasks`:

```json
"_meta": {
  "io.modelcontextprotocol/clientCapabilities": {
    "extensions": {
      "io.modelcontextprotocol/tasks": {}
    }
  }
}
```

That label is reserved for the extension, along with the `tasks/` method prefix, the `notifications/tasks/` notification prefix and the `resultType` value `"task"`.